**Q: We already built a few specialist agents in Claude Managed Agents and listed them as subagents. Does a dynamic workflow draw from that list, or is there another one?**

There is another one. Agents for workflow runs go in `workflows.predefined_agents`, and subagents go in `subagents.predefined_agents`. The lists are separate, and each holds up to 20 agents.

```json
{
  "multiagent": {
    "type": "multiagent_20261001",
    "workflows": {
      "type": "enabled",
      "predefined_agents": [{ "type": "agent", "id": "agent_01Lm4cV8yQ2tNs7XbKdR5h" }]
    }
  }
}
```

A workflow is the program that the agent writes to run many agents in phases. Its run can use the agents listed here, inline agents that the workflow defines itself, or a mix of both. When nothing is listed under `workflows`, the workflow defines every agent. Managed Agents is in beta, and Amazon Bedrock doesn't support the `multiagent_20261001` type.